A warehouse team tags incoming supplier emails with Claude Haiku 4.5 through Claude Models on Google Cloud (Google managed). A new developer tidying the code wonders whether the "@" and the digits in the model string are a leftover she can delete.

They are part of the ID. On this offering, older models have an Agent Platform API model ID that ends in `@` and a date. Claude Haiku 4.5 is `claude-haiku-4-5@20251001`. Four deprecated models follow the same pattern:

| Model (deprecated) | ID |
| --- | --- |
| Claude Opus 4.5 | `claude-opus-4-5@20251101` |
| Claude Opus 4.1 | `claude-opus-4-1@20250805` |
| Claude Opus 4 | `claude-opus-4@20250514` |
| Claude Sonnet 4 | `claude-sonnet-4@20250514` |

In the Python SDK, the full string goes into `model`:

```python
from anthropic import AnthropicVertex

client = AnthropicVertex(project_id="MY_PROJECT_ID", region="global")
message = client.messages.create(
    model="claude-haiku-4-5@20251001",
    max_tokens=1024,
    messages=[{"role": "user", "content": "Tag this email: the pallet arrives Tuesday."}],
)
```